**Routing Transcripts and Safety Cases to your bucket**

A successful save doesn't prove that Transcripts and Safety Cases will arrive when a workspace points them at one bucket and its Sealed Safety Data at another. Use a single bucket for both. On Claude Platform, with customer-owned storage in the Enterprise Frontier Safeguards (EFS) beta, you make that choice in the Claude Console: open the workspace's Data retention page, then pick one identical bucket for **Sealed Safety Data storage** and for **Safety Case and Transcript storage**.